`holds a new environment secret` is the log message that the Claude Code self-hosted orchestrator writes when it picks up a replacement secret from its `--environment-secret-file` without restarting. The orchestrator, which starts runners as cloud sessions queue, does this on Claude Code v2.1.347 or later. A restart is still required for an earlier version, for an orchestrator that reads the secret from a variable, and for one that reads it from a Kubernetes `subPath` mount. Self-hosted environments are in public beta on Team and Enterprise plans.